In the on-demand webinar "Claude Code in Financial Services: From Analyzing Data to Modernizing Legacy Systems," the live demonstrations are, by Anthropic's description, real examples of Claude Code tackling complex financial datasets and system architectures. Anthropic says the examples come with quantified improvements in two measures, migration speed and code efficiency.